Looking through logs for the error body of an attempt that was later retried? The Anthropic TypeScript SDK doesn't write it, even at its most detailed setting. The contents of uploaded and downloaded files are absent as well. So are streamed response bodies, with the exception of an event that the SDK was unable to parse. These omissions are how the `'debug'` log level works: it records HTTP requests and responses with headers and most bodies, not all of them.